A team behind a recipe app spent months polishing the prompt that rewrites family recipes into step-by-step cards, and all of that work was done against an OpenAI model. To compare vendors, they point their official OpenAI SDK client at `https://api.anthropic.com/v1/`, swap in a Claude model name and leave the prompt untouched.

This setup is Anthropic's OpenAI SDK compatibility layer, which lets OpenAI SDK code test the Claude API with a few changes. The code carries over, but a heavily adjusted prompt is probably tuned to OpenAI in particular. Before judging the recipe cards, the team should consider reworking the prompt for Claude, following Anthropic's Prompting best practices guide. Testing and comparing model capabilities is the layer's main purpose; for most use cases it is not meant as a long-term or production solution.